**If Claude Sonnet 5.6 always has thinking on, must my Python call declare it?**

No. Omitting `thinking` satisfies the model's request requirements. This Python SDK call is valid:

```python
client = anthropic.Anthropic()

response = client.messages.create(
    model="claude-sonnet-5-6",
    max_tokens=4096,
    messages=[{"role": "user", "content": "Compare queues and streams"}],
    output_config={"effort": "medium"},
)

print(f"Stop reason: {response.stop_reason}")
for block in response.content:
    if block.type == "text":
        print(block.text)
```

The `output_config` argument sets effort, the only request parameter that controls how much Claude Sonnet 5.6 thinks. The loop picks out text by checking each block's `type`, which keeps it working when a `thinking` block comes first. `response.stop_reason` reports why the response ended.